Deleting a project or a file through the Compliance API can be refused for more than one reason. The key may lack a required scope, it may be the wrong type of key, or the organization's settings may have refused the delete. Scope and key type problems also affect other requests, and they are solved by creating a key with the missing scope or using the right type before resending. The status in these cases is 403 Forbidden, which should not be retried unchanged.